Platform support for Claude prompt caching, the feature that reuses cached prompt prefixes to cut cost and latency, is stable in seven places. They are the Claude API, Amazon Bedrock, Amazon Bedrock (bedrock-runtime), Claude Platform on AWS, Claude Models on Google Cloud (Anthropic managed), Claude Models on Google Cloud (Google managed), and Microsoft Foundry.